# Troubleshooting: a Claude Tag Google Cloud connection still fails after every check

**What you see**

With a Google Cloud identity connected through Claude Tag's federated agent access, Claude reports `injection failed` with HTTP 502. Either Google's token exchange rejected Claude's identity token, or the service account impersonation that follows it was refused. The message doesn't say which check failed.

**What to rule out first**

Confirm the workload identity provider's attribute condition, then its issuer (`https://identity.anthropic.com/agents`), attribute mapping, and audience, and then the service account grant if you named a service account.

**When every check passes**

Take the problem to your Anthropic account team. For a Google Cloud connection, the evidence to include from your side is the audit log entry. Cloud Audit Logs can hold it in three places:

- The Security Token Service API entry covers the token exchange.
- The IAM Service Account Credentials API entry covers impersonation, if you named a service account.
- The Policy Denied audit log of the project that holds the pool or the service account records a refusal by a VPC Service Controls perimeter. The fix for that case is to add an ingress rule.

The first two are Data Access audit logs, which Google keeps off by default. Google also doesn't log every refused exchange, so a missing entry doesn't mean that the token wasn't issued.

**What to leave out**

Don't send the token, even when your logs show little. The reason a token was refused or not issued is recorded in Anthropic's logs, and Anthropic can find the entry from the request's time and the connection's name.